# Auto mode and Bash commands in Claude Code 2.1.327

Auto mode is a Claude Code permission mode in which a safety check decides on actions. Claude Code 2.1.327, released on November 17, 2026, tightened how Bash commands pass through it and through neighboring modes.

The first change concerned allow rules that can run any package. A rule such as `Bash(pnpm dlx *)` belongs to this kind, and the release made auto mode ignore more of them. It also began ignoring path or version forms of rules that it already ignored, for example `/usr/bin/npm run:*`. A command covered by an ignored rule is not automatically refused. The safety check decides it.

The second change concerned the setting `permissions.blockReadsOutsideWorkingDirectories`. In bypass and auto modes it started asking about more Bash commands, and in auto mode it started denying some. It also moved from asking to refusing for more Bash commands that name a path under a Read or Edit deny rule.

A third change was not described as specific to auto mode. Bash commands whose variables expand to very long text were changed to be denied, with a message that says to use shorter values or a file.

Finally, the release rewrote a notice. Auto mode shows it when it falls back to billed classifier requests. The new wording said that an upcoming release removes this fallback, and that each action the fallback would have checked will then be asked about or denied. Version 2.1.327 changed the notice only, and the removal itself was announced for later.